**Q: I'd rather skip the proxy for my Zoom Video SDK signature endpoint. My site is HTTPS and the Express API is plain HTTP. Adding CORS is enough, isn't it?**

CORS alone won't be enough in that arrangement. The Zoom plugin's Video SDK skill (partner-built, in anthropics/knowledge-work-plugins) warns that browsers block mixed content, meaning an HTTPS page calling an HTTP API. CORS configuration is a listed approach, though: it is the skill's second option for making the signature endpoint reachable, after the recommended same-origin proxy. On an Express.js backend it looks like this, with your app's own domain replacing the placeholder:

```javascript
const cors = require('cors');
app.use(cors({
  origin: ['https://your-domain.com'],
  credentials: true
}));
```